A finance director at an engineering firm tracks Claude costs in a spreadsheet with three tabs: one for the whole company, one for each department and one for a few heavy users. Each month she emails people who have gone over their allowance. She would prefer caps that the product enforces.

Claude Enterprise plans have hierarchical spend limits whose three levels match her tabs:

1. Organization covers the entire Claude Enterprise org.
2. Group controls cover groups defined with RBAC (role-based access controls).
3. Individual covers one specific user.

The Primary Owner or an Owner sets each level, and the settings are managed in Organization settings → Usage. The limits cascade, so no user can spend past the organization-level limit. That top level needs care, because every account loses access to Claude Enterprise once it is reached.